**Only the intro sentence shows up in my app**

*I print the first content block of Claude's reply and get "Here's what I found about Acme Dashboard:" and nothing useful. Was the answer cut off?*

The rest is in the later blocks. When a model such as `claude-opus-5-6` cites `search_result` blocks through the Messages API, the assistant `content` is a series of text blocks. Some are uncited lead-ins with no `citations` field, and others carry a `citations` array of `search_result_location` objects:

```json
[
  { "type": "text", "text": "Here's what I found about Acme Dashboard:\n\n**What it does:** " },
  {
    "type": "text",
    "text": "Acme Dashboard is a monitoring tool for distributed systems.",
    "citations": [{
      "type": "search_result_location",
      "cited_text": "Acme Dashboard is a monitoring tool for distributed systems.",
      "source": "https://docs.company.com/overview",
      "title": "Product Overview",
      "search_result_index": 0,
      "start_block_index": 0,
      "end_block_index": 1
    }]
  }
]
```

Read all the text blocks in order to get the full answer.